**Silencing Claude Code mobile notifications while at the computer**

A person sitting at the machine where they use Claude Code may not want push notifications arriving on their phone. Version 2.1.181, released June 17, 2026, provided a way to suppress them by means of a marker file. The mechanism is an environment variable that points at that file, and the variable is called `CLAUDE_CLIENT_PRESENCE_FILE`.